**How to read an entry in `claude-code/claude-md/`**

The `claude-code/claude-md/` directory of the GitHub repository anthropics/claude-code-playground holds `CLAUDE.md` files, which are files of instructions that people use as one way of configuring Claude Code. The steps below suit the way the entries are put together.

**Step 1: Look at the template.** Every entry in the directory is written to the repository's `_template/README.md`, so reading that template shows the format the entries follow.

**Step 2: Find out what the project is.** The commentary that accompanies each file describes the project. Read that description before the instructions themselves.

**Step 3: Read about what stayed.** Another part of the commentary identifies which instructions earn their place in the file.

**Step 4: Read about what went.** The commentary also names the instructions that were removed and gives the reasons for removing them.

**Step 5: Allow for edits.** Before a file is added to the directory, it is scrubbed of anything project-internal. As a result, some of the files may be lightly edited from the original, and a published file should not be assumed to match the original word for word.

**Step 6: Treat the entry as an example.** The repository's `claude-code/README.md` says that its setups are personal ones, shared as-is, and that they are not recommendations.